To check board-game rulebooks for contradictions, a publisher's developer wants an agent that extracts text and runs comparison scripts. His first practical question is which computer will execute those scripts.

In Claude Managed Agents (beta), the environment answers that. Tools and code run in a sandbox, an isolated workspace such as a container where the agent issues commands and works on files. The two environment types differ in who runs that sandbox:

* **Cloud environment:** Anthropic manages the sandbox, and the comparison scripts execute there. This is the default.
* **Self-hosted sandbox:** the scripts execute on the publisher's own infrastructure, carried out by a worker, a program that the publisher runs.

So the developer is picking an operator for the workspace. Rulebook PDFs that can be processed on Anthropic-managed infrastructure suit the cloud environment, and scripts that must run on company machines call for a self-hosted sandbox.